**I'm on `web_fetch_20260309`. Can I control whether fetched pages get echoed back in the API response, or do I need to upgrade?**

You need to upgrade. The setting is `response_inclusion`, and it requires `web_fetch_20260318` or later of Claude's web fetch tool. Its scope is narrow: it determines how fetch result blocks appear in the response when the result was consumed by a code execution call that completed within that same response.

The default value is `"full"`, so changing the version alone leaves those blocks in place. Set the value to `"excluded"` to drop them. Microsoft Foundry deployments hosted on Azure don't offer response inclusion, since `web_fetch_20250910` is the only version they support.